**Mutable fields in Update Service Account (Claude API, beta)**

Update Service Account, `POST /v1/organizations/service_accounts/{service_account_id}`, can change exactly two properties of a service account, which is a named non-human identity in an organization. Those properties are `description` and `organization_role`. The `name` cannot be changed. A request body that sets both mutable fields looks like this:

```json
{
  "description": "Deploys from CI",
  "organization_role": "developer"
}
```

Both fields are optional, and archived service accounts cannot be updated at all.